The agent ID returned by `agents.create` in Claude Managed Agents is meant to be stored. An agent is a persistent, reusable, versioned object, so it is created a single time and its ID goes into every later `sessions.create` call. If an application must provision agents in code, the create call is part of setup and stays out of the request path. In the Python sketch below, `stored_agent_id` and `stored_environment_id` were saved during setup.

```python
# Request path: reuse the stored ID, with no agents.create call
session = client.beta.sessions.create(
    agent=stored_agent_id,
    environment_id=stored_environment_id,
    async_tools={"type": "enabled"},
)
```